# True or false: five claims about Claude Platform billing

**1. "Once a turn ends, web search results stop costing anything."**
False. With the web search tool on the Claude API, results are counted as input tokens in later conversation turns. They also count within a single turn while Claude goes on searching.

**2. "There is no way to limit how many tokens a web fetch brings in."**
False. The web fetch tool has a `max_content_tokens` parameter for this purpose. Choose a value that suits your use case and budget, so that an unexpectedly large page or file does not consume excessive tokens.

**3. "About 735 tokens per tool definition is a valid computer use figure."**
True only for the earlier tool versions. For `computer_20251124` and `computer_20250124`, a tool definition takes about 735 input tokens (measured with `computer_20250124`), and the system prompt grows by 466–499 tokens. Do not carry these numbers over to `computer_toolset_20260801`, which has its own overhead.

**4. "Claude Managed Agents is billed on tokens alone, at the same rates wherever it runs."**
False on both counts. Session runtime is a second billing dimension next to tokens. Anthropic's listed Managed Agents rates do not apply on Amazon Bedrock, where AWS does the billing. For self-hosted Claude Managed Agents, your Anthropic account team provides the pricing.

**5. "Some platforms bill in Claude Consumption Units."**
True. On Claude Platform on AWS, the token and runtime charges of a Claude Managed Agents session are converted to Claude Consumption Units at the standard rate. Claude Models on Google Cloud (Anthropic managed) uses Claude Consumption Units for billing as well.